**What does an event look like when it reaches my MCP Events client, and do I need to keep any of it?**

Every event in MCP Events, the Beta extension to the Model Context Protocol, is delivered as an "occurrence" with five fields:

```
{eventId, name, timestamp, data, cursor}
```

The part to keep is `cursor`, an opaque, server-defined position in the event stream. Your client stores it after each delivery, because that stored value is what it resubscribes with following a disconnect or restart. `eventId` is stable for an upstream event, which lets you discard duplicates within a subscription. Treat the contents of `data` as untrusted: payloads come from external systems and can carry prompt injection, so sanitize or sandbox them before they reach a model.